`temperature`, `top_p`, and `top_k` are the sampling parameters, and all three should be omitted from requests to `claude-fable-5-2` (Claude Fable 5.2) and `claude-mythos-5-2` (Claude Mythos 5.2). Certain values of these parameters cause the API to return a 400 error, which leaving them out avoids. The guidance is carried over from Claude Fable 5.1, where the same three parameters are also left out of requests.